`qty_suspect_is_minimum` is a field used by the `ncr-writeup` skill in Anthropic's Claude for Manufacturing plugin, which writes nonconformance reports (NCRs). When a widened suspect quantity is still only what can be counted, the skill treats it as a floor. Claude is told to set `qty_suspect_is_minimum` and write the figure in the form "at least 660" everywhere it is printed. A related rule covers `qty_found`: where no count of parts found was recorded, it is null with a `qty_found_reason`, never a number filled in.